**Why tiny labels can vanish from a large upload**

Sending a very large chart to claude-fable-5 does not guarantee that the model receives every pixel. When a side is longer than 2576 pixels, or the picture costs more than 4784 visual tokens (each covering a patch of 28 by 28 pixels), what reaches the model is a smaller copy, and fine print in it is smaller too. The cause is the automatic scaling down that oversized images undergo before Claude views them. On the standard resolution tier, it begins above 1568 pixels or 1568 tokens.